**Q: I set a limit when fetching a long chat and got only part of it. How do I get the rest, and can I decode the cursor to build my own?**

The Get chat messages endpoint of Anthropic's Compliance API returns three pagination fields. `has_more`, which defaults to false, says whether more messages exist beyond the current result set. `last_id` and `first_id` are cursors for the last and first messages returned. Pass `last_id` as `after_id` to page forwards, or `first_id` as `before_id` to page backwards:

```bash
curl -G https://api.anthropic.com/v1/compliance/apps/chats/$CLAUDE_CHAT_ID/messages \
    --data-urlencode "after_id=$LAST_ID" \
    --data-urlencode "limit=100" \
    -H 'anthropic-version: 2026-10-21' \
    -H "Authorization: Bearer $ANTHROPIC_COMPLIANCE_API_KEY"
```

Here `LAST_ID` holds the `last_id` of the most recent response. Don't decode either cursor. Both are opaque strings, and their format may change without notice.